`DelegateExtension` is the one shape that a second model call takes in the reference commerce agents of Anthropic's anthropics/commerce-agents repository. It is defined in `commerce_common/delegation.py`, where `commerce_common/` stands for the directory `commerce-common/commerce_common/`. In these shopping and merchant agents one model owns the conversation, with no router, classifier, or hand-off. Any further model call that the architecture allows for delegated work, called a delegate, is written as a `DelegateExtension` and in no other form.